Diego, a graduate student, runs Linux tools on his Windows laptop through a WSL setup he made years ago. He wants Claude Code to confine the shell commands Claude runs on his thesis code, but his attempt ends in an error about WSL.

The feature he wants is Bash sandboxing, which limits where Claude's commands can write and which hosts they can reach. The `/sandbox` command reports `Sandboxing needs WSL2`, and the fix is to move his Linux distribution from WSL1 to WSL2.

In PowerShell, he first finds the distribution's name:

```powershell
wsl -l -v
```

Then he converts it, replacing `<distribution>` with that name:

```powershell
wsl --set-version <distribution> 2
```

Bash sandboxing on Linux and WSL2 also relies on the `bubblewrap` and `socat` packages. A missing package can stop it from starting, so Diego installs both.